**Q: What exact signature does a middleware class need in the Anthropic PHP SDK, and where does it get plugged in?**

Implement `Anthropic\Middleware` and define `handle(RequestInterface $request, \Closure $next): ResponseInterface`. The request and response types come from the `Psr\Http\Message` namespace. Middleware is code that wraps every HTTP request the client sends, and `$next` is the closure that forwards the request. This class stamps an `x-trace-id` header on each one:

```php
use Anthropic\Middleware;
use Psr\Http\Message\RequestInterface;
use Psr\Http\Message\ResponseInterface;

final class TracingMiddleware implements Middleware
{
    public function handle(RequestInterface $request, \Closure $next): ResponseInterface
    {
        return $next($request->withHeader('x-trace-id', bin2hex(random_bytes(8))));
    }
}

$client = new Client(requestOptions: ['middleware' => [new TracingMiddleware()]]);
```

Registration happens in the last line: you pass an instance, inside an array, under the `middleware` key of `requestOptions`.